**Avoiding a validation refusal when a mod helper takes `$`**

A Claude Code mod that hands the mods API object `$` to its own helper function can be refused by validation depending on where the helper is declared. Take a retry design with three parts: a `pendingText` variable holding a refused or dropped prompt, a `submitPrompt($, text)` wrapper around `$.prompt.submit`, and a `turn.complete` hook that resubmits the text. The variable and the wrapper belong above `register`, and only the hook belongs within it. The rule behind this layout is that `$` can't be passed to a function declared inside `register`.